**Q: A while back I tested Claude Code and subagents couldn't create their own subagents. A colleague insists they can. Who's right?**

Possibly both of you, depending on the version. Nesting is governed by `CLAUDE_CODE_MAX_SUBAGENT_SPAWN_DEPTH`, the number of subagent layers allowed below the main conversation. In Claude Code v2.1.217 through v2.1.218, its default was 1, so a subagent couldn't spawn its own unless you raised the limit. Version 2.1.219 raised the default to 3.

From v2.1.219 on, with the variable unset, your colleague's description holds: subagents can spawn subagents, and only a subagent at the third layer is blocked from spawning further. If you preferred the behavior you tested, setting the variable to `1` brings it back by turning nesting off.